# How to put a person in charge of paused tool calls (Managed Agents, C#)

Under the `auto` permission policy, a Claude Managed Agents tool call (beta) can pause until your client allows or denies it. These steps hand that choice to someone at a terminal.

**1. Write the approval function.** It is your code, like the custom tool runner, and both receive the tool's name and an `IReadOnlyDictionary<string, JsonElement>` of input.

```csharp
bool Approve(string name, IReadOnlyDictionary<string, JsonElement> input)
{
    if (unattended) return false; // your own flag: nobody is watching
    Console.Write($"Allow {name} {JsonSerializer.Serialize(input)}? [y/N] ");
    return Console.ReadLine() == "y";
}
```

Denial is the right answer for an unwatched run. Returning `true` for everything is never acceptable.

**2. Turn the answer into a confirmation.**

```csharp
Task Confirm(string id, bool allowed) =>
    client.Beta.Sessions.Events.Send(session.ID, new() { Events =
        [new BetaManagedAgentsUserToolConfirmationEventParams { ToolUseID = id, Result = allowed ? "allow" : "deny" }] });
```

**3. Prompt only for `"ask"`.** With `string? permission = e.EvaluatedPermission?.Raw();` computed per stream item, toolset and MCP calls need an answer in that case alone. Prefixing the MCP server's name shows the person where a tool comes from.

```csharp
case BetaManagedAgentsAgentToolUseEvent call when permission == "ask":
    await Confirm(call.ID, Approve(call.Name, call.Input));
    break;
case BetaManagedAgentsAgentMcpToolUseEvent call when permission == "ask":
    await Confirm(call.ID, Approve($"{call.McpServerName}/{call.Name}", call.Input));
    break;
```

**4. Don't quit on every idle event.** A `BetaManagedAgentsSessionStatusIdleEvent` whose `StopReason.Value` is `BetaManagedAgentsSessionRequiresAction` leaves the turn open, so keep reading. Print `idle.StopReason.Type.Raw()` and `idle.StopDetails` so that the operator sees why the session went idle, including a refusal if the details show one.